A freelancer building a code-review bot wants clients to ask follow-up questions the next day. His first idea is to invent his own conversation key, but he needs something the agent will recognize.

Each interaction with the Claude Agent SDK creates or continues a session, and the session ID is what he needs to resume later. In both Python and TypeScript he can capture it from `ResultMessage.session_id`, on the message that ends the loop.

The ID is also available on the init `SystemMessage` at the start of a run. TypeScript exposes it there as a direct field, while Python nests it in `SystemMessage.data`. If he writes the bot in Python, `ClaudeSDKClient` handles session IDs automatically across multiple calls.